**Numbers that mark a growth candidate**

Earnings up more than 20% year over year, revenue up more than 15%, and return on invested capital above 15% are the general numeric bars in one Anthropic stock screen. For software-as-a-service (SaaS) companies, strong net retention is set at more than 110%. Two directional signals round it out: margins that are widening and a revenue growth rate that is rising. This set of criteria is the growth screen of the idea-generation skill in anthropics/financial-services.